Short summaries from a city-council transcript tool always arrive, but its full-length reports never do. The logs show the same request going out, stopping after 30 seconds, and going out again. Months ago someone had built the Claude client as `Anthropic(timeout=30.0)`.

The Anthropic Python SDK is doing what that setting implies. When a non-streaming request has an expected latency longer than its timeout, the client ends the connection and retries without receiving a response. Timed-out requests are retried twice by default, and the exception raised on timeout is `APITimeoutError`.

One fix is to give only the report call more time:

```python
report = client.with_options(timeout=300.0).messages.create(
    max_tokens=4096,
    messages=[{"role": "user", "content": "Write the full meeting report."}],
    model="claude-opus-5-6",
)
```

The other is the streaming Messages API, which is worth considering for any longer-running request.